**Forum thread: "Do I have to save a PDF to disk before sending it to Claude as base64?"**

*Question.* My Python function fetches a PDF from the web and asks `claude-opus-5-6` several questions about it through the Messages API. I would rather not write temporary files. Is that possible, and how should I handle the repeated questions?

*Accepted answer.* No local file is required. Download the bytes, encode them in memory, and place the string in a `document` content block:

```python
import base64
import anthropic
import httpx2

pdf_url = "https://assets.anthropic.com/m/1cd9d098ac3e6467/original/Claude-3-Model-Card-October-Addendum.pdf"
pdf_data = base64.standard_b64encode(
    httpx2.get(pdf_url, follow_redirects=True).content
).decode("utf-8")

client = anthropic.Anthropic()
message = client.messages.create(
    model="claude-opus-5-6",
    max_tokens=1024,
    messages=[
        {
            "role": "user",
            "content": [
                {
                    "type": "document",
                    "source": {
                        "type": "base64",
                        "media_type": "application/pdf",
                        "data": pdf_data,
                    },
                    "cache_control": {"type": "ephemeral"},
                },
                {"type": "text", "text": "List the evaluations this document reports."},
            ],
        }
    ],
)
```

The `source` object holds three fields: `type` set to `base64`, `media_type` set to `application/pdf`, and `data` holding the encoded string. If you ever start from a file on disk, only the origin of the bytes changes: open it with `open("document.pdf", "rb")` and encode `f.read()`.

For your repeated questions, look at `cache_control`. It marks the PDF for prompt caching, which improves performance when you query the same document again. The field sits next to `source` on the block, one level above `data`. Remove that line and you have the plain, uncached base64 block.

*Follow-up.* Some of my PDFs are very long. Anything else?

*Reply.* Split large PDFs into chunks when needed. That and prompt caching for repeated analysis are both recommended practices for PDFs on Claude.